**Q: How can I see the files that belong to one particular Managed Agents session from Ruby? I went looking for a method under `sessions` and I'm not sure that's the right place.**

Look under `client.beta.files`. Call `list` with the session's ID as `scope_id`, and include the `managed-agents-2026-04-01` beta in the `betas` array:

```ruby
files = client.beta.files.list(
  scope_id: "sesn_abc123",
  betas: ["managed-agents-2026-04-01"]
)
```

Replace `sesn_abc123` with your own session ID. The keyword is named `scope_id`, even though the value you supply identifies a session, and it is passed together with the beta name on this call. The listed files are in `files.data`, and each one has an `id` that `client.beta.files.download` accepts, for example `files.data[0].id` for the first.